The Customer.io connector for Claude splits its operations across three separate tools. Reads go through `cio_read_api`, writes go through `cio_write_api`, and deletes go through `cio_delete_api`. Because each kind of operation has its own tool, the user can approve reading, writing, and deleting in Customer.io independently of one another.